Sequential workflows and pipeline automation, where each stage calls for its own expertise, can be mirrored in how a Claude Code plugin arranges its agents. The planning phase goes to `planning-agent.md`, the coding phase to `implementation-agent.md`, the testing phase to `testing-agent.md` and the deployment phase to `deployment-agent.md`. Anthropic's plugin-structure skill presents this stage-by-stage layout in `component-patterns.md` as workflow-based organization of agents.